To avoid failing halfway through a job, a meeting notes agent runs a small health check on its saved OAuth login for a calendar tool. The check itself is what breaks. It returns status 400 with a message starting:

```
Requests sent from a sandbox with restricted network access are not allowed to validate a credential.
```

The saved login is an `mcp_oauth` vault credential in Claude Managed Agents, which is in beta with the header `managed-agents-2026-04-01`. The health check runs from code inside a `limited` cloud sandbox, and the Claude API returns this 400 for requests from there that validate an `mcp_oauth` vault credential.

The developer should move the validation request out of the sandbox. Adding hostnames to `allowed_hosts` will not clear the error, because the Claude API issues it. Switching to `unrestricted` networking is the wrong fix, since anything in the sandbox could then leave it.